September 10, 2026 is the date from which Enterprise organizations get Claude's own browser in Claude Cowork switched on by default, with one exception: it stays off for an organization that has turned it off. At launch, the Enterprise default is off. Team plans follow a simpler pattern, with the feature on by default as the rollout proceeds. The feature under these defaults is the Cowork built-in browser in the Claude Desktop app.